Privacy mode, the setting that hides balances without hiding chats, is part of Claude's Personal Finance. According to the Claude changelog entry of December 18, 2026, Personal Finance is in beta, and the beta is on the Pro, Max, and Ultra plans in the US. Privacy mode comes as a piece of that beta feature.